**Our Claude apps gateway has `allow_cidrs` limited to private ranges, so a tunnel in front of it should be safe to expose, right?**

No. The allow list judges the client address as the gateway resolves it. If a load balancer, port-forward, or tunnel relays the traffic and isn't listed in `listen.trusted_proxies`, the address the gateway sees is the relay's own, which is usually private. A private `allow_cidrs` list won't catch that traffic. The runtime warning about public clients, logged while `allow_cidrs` is empty, misses it for the same reason.

If the relay belongs in `listen.trusted_proxies`, add it there in `gateway.yaml`. Whether or not you list it, keep the gateway and everything in front of it unreachable from the public internet.